**Q: Which systems should a legal pilot connect Claude to first?**

According to the adoption roadmap in Anthropic's guide "Claude for the legal industry," the connector set usually starts with the Microsoft 365 connector, which gives access to Outlook, Teams, SharePoint and OneDrive. To that, firms add one or two systems the pilot team relies on most. Common starting points are iManage or NetDocuments for matter files, Thomson Reuters for research, and Ironclad or DocuSign for contracts. There are two ways to get them: a firm can install them a la carte as MCP (Model Context Protocol) connectors, or access them inside one of Anthropic's legal plugins.